**`iosSimulatorEnabled`, `mcpWriteToolsAlwaysAllowEnabled` and `coworkVmDiskSizeGB` in Claude Desktop**

These three MDM keys (names for plist or registry deployment) were added in Claude Desktop v19.9903.0 on 2026-12-10. `iosSimulatorEnabled` is a boolean that allows the iOS Simulator. `mcpWriteToolsAlwaysAllowEnabled` is a boolean that allows persistent approvals for write tools. `coworkVmDiskSizeGB` is an integer that sets the workspace VM disk size. Their JSON equivalents, for non-MDM users or Bootstrap, live in three different objects, shown here with type placeholders:

```json
{
  "codeSurface": { "iosSimulatorEnabled": "<boolean>" },
  "mcp": { "writeToolsAlwaysAllowEnabled": "<boolean>" },
  "workspace": { "vmDiskSizeGB": "<integer>" }
}
```